**How long the Level 3 evaluations took**

The Level 3 evaluation (summary indexing plus re-ranking) in the Claude Cookbook guide "Retrieval augmented generation", published July 2, 2024, has a retrieval part and an end-to-end part. In the recorded run, the retrieval part covered 100 questions in about 1 minute 29 seconds, or roughly one question per second. The end-to-end part was much slower, at about 5 to 6.5 seconds per question. These timings came from a run with Claude 3 Haiku for generation and Claude 3.5 Sonnet as the judge.